The AV technician for a company town hall on Zoom Events wants a small tool that checks how a session is set up to be broadcast live and then corrects those settings before the start time. Which permissions does the tool need?

Two endpoints handle a session's livestream configuration, and each has its own granular OAuth scope, the permission tied to that endpoint. The scopes reference in the partner-built Zoom plugin, in Anthropic's knowledge-work-plugins repository, lists "Get session livestream configuration" with a read scope and "Update session livestream configuration" with an update scope:

```
zoom_events:read:session_livestream_config
zoom_events:update:session_livestream_config
```

Both are also available with an `:admin` suffix, giving `zoom_events:read:session_livestream_config:admin` and `zoom_events:update:session_livestream_config:admin`. A tool that both checks and corrects the settings uses the read scope and the update scope.